The invoice-chase skill's firm reminder example, in Anthropic's Small Business plugin, leaves the late-paying customer what it calls a professional out. Near the end, the sample email invites the customer to reply if there is a question about the invoice. The example counts this among the reasons the email works, and it notes that the invitation is made without being apologetic.